Events from the Zoom Video SDK reach a Flutter app over an event channel, which is its own layer in the SDK's Flutter wrapper. According to the video-sdk skill of the partner-built Zoom plugin (in Anthropic's knowledge-work-plugins GitHub repository), that channel works via a listener named `ZoomVideoSdkEventListener` and a set of constants named `EventType`.